Each team at a semiconductor-design firm appends a line to a shared log file whenever it calls Claude, so that someone can tally who calls most. Half the scripts forget to log.

The Usage and Cost Analytics API (beta) already attributes requests. Its `actor` dimension is the identity behind a request, such as a user, a service account, or, when no other identity is behind it, the API key itself. Group by it and rank by request count with the Python SDK:

```python
from itertools import islice
import anthropic

client = anthropic.Anthropic()

rows = client.beta.organization.analytics.usage.list(
    starting_at="2026-09-01T00:00:00Z",
    ending_at="2026-10-01T00:00:00Z",
    group_by=["actor"],
    order_by="requests",
    limit=25,
)

for row in islice(rows, 25):
    print(row.group.actor, row.usage.requests)
```

The busiest callers come first. Because the SDK keeps fetching pages, `limit=25` is only the page size, and `islice` stops the loop at 25. Usage with no attributable identity has `actor: null`.